**Refusing tokens that were meant for another service**

Lena's company runs several services behind one login system. She is adding a C# tool server for AI clients and wants it to turn away a token that was issued for the billing API.

The audience check does this. For a Model Context Protocol (MCP) server built with the C# SDK and ASP.NET Core's JWT bearer authentication, the audience, meaning the recipient a token is issued for, is the URL that clients connect to. Lena sets it in `AddJwtBearer` and makes a trailing slash count as a difference:

```csharp
var mcpServerUrl = "http://localhost:3000/mcp";

// inside AddJwtBearer(options => { ... })
options.BackchannelTimeout = TimeSpan.FromSeconds(5);
options.MapInboundClaims = false;
options.TokenValidationParameters = new TokenValidationParameters
{
    ValidAudience = mcpServerUrl,
    IgnoreTrailingSlashWhenValidatingAudience = false,
    NameClaimType = "sub",
    ValidAlgorithms = [SecurityAlgorithms.RsaSha256],
};
```

Alongside the audience, this configuration lists `RsaSha256` as the only valid algorithm, uses `sub` as the name claim, switches off `MapInboundClaims`, and sets a 5-second `BackchannelTimeout`.